Each quarter, office manager Gabriel congratulates colleagues who earned a Claude Academy badge. The small tool he uses crashes when it tries to read a date for someone who hasn't earned one yet.

His data comes from List Academy Enrollments (`GET /v1/organizations/academy/enrollments`), a beta Claude API endpoint. Three fields in each enrollment are RFC 3339 timestamps, a standard date-and-time format:

```json
"badge_issued_at": "2026-12-08T18:04:10Z",
"created_at": "2026-12-03T16:20:00Z",
"updated_at": "2026-12-08T18:04:10Z"
```

`created_at` records when the member first enrolled, and `badge_issued_at` records when the course badge was issued. `badge_issued_at` is null while the member has no badge, so Gabriel's tool should check for null before parsing it.

The endpoint accepts an Admin API key with the `read:academy` scope and serves Claude Enterprise organizations only. Claude Platform (Claude Console) organizations and organizations with HIPAA readiness enabled cannot call it.